A logistics company runs a shipment-email classifier on the Claude API and pays by invoice under an arrangement with Anthropic sales. An engineer links the company's Claude Team plan to that Console organization and asks whether he now has to prepay a balance to prevent an outage when the monthly pool is used up.

For an organization invoiced through Anthropic sales, usage beyond the API credits included with a Max, Ultra, or Team plan is billed as usual. The included credits cover usage first, and whatever exceeds them is billed the way it was before linking. If the team's pool is $260 USD for the month, classifier usage past that amount is billed in the usual way. The usage paid with included credits still counts toward the organization's monthly spend cap.